**Web fetch results contain documents. Do I have to strip them from history now?**

I heard that Claude API version `2026-10-21` bans documents in assistant turns. My agent replays its whole conversation, including web fetch tool results that Claude returned, and those have documents inside. Will the replay fail?

**Answer:** No, leave those results alone. The rule in `2026-10-21` targets a `document` block that sits directly in an `assistant` message, and such a request returns a 400 error. A document nested inside another block, such as a web fetch tool result that Claude returned, is still accepted. What you do need to find is any code of your own that puts a `document` block straight into an `assistant` message. Move those documents into `user` messages.